Entries in an agent's `skills` array (`Skills` in C# and Go) in Claude Managed Agents (beta) attach skills, which are reusable file-based resources of domain expertise. An entry refers to one of two types. Pre-built Anthropic skills cover common document tasks, and custom skills are ones you write and upload to your workspace. The array is one of two delivery routes; the second is loading skills from a GitHub repository mounted on the session.